Omar, a data analyst at a bicycle-sharing company, launched a bulk classification job on Claude from a notebook that has since crashed. He still has a terminal, his API key and the job's ID, and he wants to stop the job without writing a program.

One curl command against the beta Cancel a Message Batch endpoint of the Claude API does it. The request is an empty POST:

```bash
curl https://api.anthropic.com/v1/messages/batches/$MESSAGE_BATCH_ID/cancel \
    -X POST \
    -H 'Content-Length: 0' \
    -H 'anthropic-version: 2026-10-21' \
    -H "Authorization: Bearer $ANTHROPIC_API_KEY"
```

He sets `MESSAGE_BATCH_ID` to the Message Batch's ID and `ANTHROPIC_API_KEY` to his key. The command works any time before processing ends, and requests that are in progress and non-interruptible may still complete.